A developer on a remote-interview tool finds that when a candidate turns their camera on partway through a call, nothing appears on the interviewer's screen. When the camera goes off, she also needs the app to react.

The Zoom Video SDK for Web fires `peer-video-state-change` when another participant's video state changes. Its payload carries `action` and `userId`. The Video SDK Web reference in the partner-built Zoom plugin (anthropics/knowledge-work-plugins) attaches video on `'Start'` and detaches it on `'Stop'`:

```javascript
client.on('peer-video-state-change', async (payload) => {
  const { action, userId } = payload;

  if (action === 'Start') {
    const element = await stream.attachVideo(userId, VideoQuality.Video_360P);
    container.appendChild(element);
  } else if (action === 'Stop') {
    await stream.detachVideo(userId);
  }
});
```

`attachVideo()` returns an element, which the app appends to its own container. `VideoQuality` is imported from `@zoom/videosdk`, and `stream` comes from `client.getMediaStream()`.